**Our backend is Go, but the admin samples I find are Python. Do I need a different approach?**

*All I want at first is to print details about the organization my credential belongs to.*

The approach is the same. Anthropic's Admin API manages your organization (members, workspaces, keys) and does not send messages. Its common operations have the same shape in every SDK language, and only the spelling differs from the Python form. In Python, this call returns information about your own organization:

```python
org = client.beta.organization.retrieve()
```

Go spells that particular call `Organization.Get(ctx)`, under `client.Beta`. TypeScript writes sub-resources in camelCase, such as `apiKeys` and `rateLimits`. The Admin API is in every SDK release from August 26, 2026 on, so check your SDK version if the accessor is missing.